A release manager would like a command of her own to run just before Claude executes a shell command in CI, starting with a simple printed message. The nesting of the JSON is what confuses her.

The Claude Code Base Action (`anthropics/claude-code-base-action`) runs Claude Code in GitHub Actions and supports hooks, which fire before or after tool execution, through its `settings` input. The inline example in its README defines one like this:

```json
{
  "hooks": {
    "PreToolUse": [{
      "matcher": "Bash",
      "hooks": [{
        "type": "command",
        "command": "echo Running bash command..."
      }]
    }]
  }
}
```

The word `hooks` appears at two levels. The outer `hooks` key holds a `PreToolUse` array. Each entry in that array has a `matcher`, here `"Bash"`, and its own nested `hooks` array. Objects in the nested array carry `"type": "command"` and a `command` string.